**The staff engineer review pattern in Claude Code**

Staff engineer review is a planning pattern from the Claude Code team at Anthropic, and it uses two Claudes. One Claude writes the plan. The user then spins up a second Claude and has it review that plan in the role of a staff engineer. The pattern belongs with plan mode, the Claude Code mode for starting complex tasks, which Shift+Tab cycles into.